**Suppose the setup we ship today scores below the quality bar. Does a latency search on the Claude API then just accept anything that's faster and no worse than that?**

No. In a measured latency search, where many speed changes to a Claude API workload are weighed against each other on an eval, a current setup that misses the bar changes the first job. You begin by finding a configuration (a combination of model, effort and thinking) that clears the quality bar. That configuration becomes the baseline, the reference that runs in every later pass, in place of the failing setup. Agree on this handling at the start, while you are writing down the decision rules, so it is already settled before any comparison runs.